**Scheduling a weekly sync for five people is eating my mornings. How much of that can Claude take over?**

Most of it, through Claude's Google Calendar connector. Claude can find mutual availability across attendees, create the event, manage the attendee list, and set it up as a recurring meeting. Later it can update or delete events if plans change.

The connector also lets Claude view your events and calendars, including shared calendars that you have access to. For invitations that come to you, Claude can respond with accept, decline, or tentative. By default, outside Auto mode, each action Claude takes on your behalf requires your explicit approval.